# Decision guide: which Claude Code accessibility option fits you?

Claude Code offers several accessibility options, and screen reader mode is only one of them. Find the case below that describes how you work.

**You use VoiceOver, NVDA, or another screen reader in a terminal.** Turn on screen reader mode, an opt-in mode that replaces the visual interface with labeled, linear text. Running `claude --ax-screen-reader` enables it for a single session.

**You use a screen reader in the chat panel of the Claude Code extension for VS Code.** Screen reader mode is not needed there. The panel works with your screen reader without it, provided you run Claude Code v2.1.236 or later.

The remaining cases call for a specific option in place of screen reader mode.

**You use a screen magnifier, such as macOS Zoom.** Set the `CLAUDE_CODE_ACCESSIBILITY` environment variable to `1`. Claude Code then keeps a terminal cursor visible. That cursor tracks the input caret as you type, and it follows the highlighted row in menus and panels such as `/config` and `/plugin`.

**You want less motion on screen.** Set `prefersReducedMotion` to `true` in your Claude Code settings. Spinners, shimmer, and other animations are reduced or removed.

**You need colorblind-friendly colors.** Change the `theme` setting, which controls the interface colors. The colorblind-friendly choices are `dark-daltonized` and `light-daltonized`. If you prefer to choose from inside a session, run the `/theme` command.

Note the difference in kind: `CLAUDE_CODE_ACCESSIBILITY` is an environment variable, while `prefersReducedMotion` and `theme` are settings.